For a progress view that shows what the coordinator is doing, when each subagent's thread changes status, and which messages pass between threads, one stream is enough in Claude Managed Agents (beta). Debugging a subagent's individual tool calls takes more, since that stream condenses subagent activity and doesn't include all of them; the per-thread endpoints under `/v1/sessions/{sid}/threads/{tid}` hold the detail. The condensed stream is the multiagent session's own event stream, known as the primary thread.